**The `base64` image source in `anthropic_beta_deployments`**

`items.initial_events.user_message.content.image.source.base64` is a nested schema of the `anthropic_beta_deployments` data source in the Anthropic Terraform provider, which is in public beta. It belongs to an image block in a deployment's initial user message and has two read-only String attributes. `data` is the Base64-encoded image data. `media_type` is the MIME type of the image, with "image/png", "image/jpeg", "image/gif" and "image/webp" given as examples.

```
items.initial_events.user_message.content.image.source.base64
  data        (String)
  media_type  (String)
```